The paths `/v1/agents`, `/v1/sessions` and `/v1/environments` belong to Claude Managed Agents (beta) and are covered by its data handling rules. Under those rules, the three endpoints are not eligible for HIPAA. They are also not eligible for zero data retention (ZDR), with one exception: self-hosted Managed Agents under Legacy ZDR.